A patent-research tool built on Claude Opus 4.7 runs dozens of web and knowledge-base searches, and it delegates some to subagents. The developer never chose how hard the model should work and kept a small output cap from an earlier prototype.

Two request fields on the Claude Messages API need changing. The first is effort, which controls token spending and defaults to `high` on this model. For coding, agentic work and exploratory tasks such as repeated tool calling, detailed web search and knowledge-base search, Claude Opus 4.7 should start at `xhigh`. Token usage will be meaningfully higher than at `high`.

The second is `max_tokens`. At `xhigh` or `max`, it must be large enough for the model to think and act across subagents and tool calls. About 64k is a reasonable start, tuned afterward:

```json
{
  "model": "claude-opus-4-7",
  "max_tokens": 64000,
  "output_config": {"effort": "xhigh"}
}
```